**Deleting the Claude Science data folder**

The data folder of the closed Claude Science desktop app is `~/.claude-science`, or `%USERPROFILE%\.claude-science` on Windows. Deleting it removes all projects, artifacts, conversation history, environments and settings, and it signs you out. The work you could have added to Claude goes with it, and the app can't get the folder back from your Claude account. Before deleting, add your work to Claude at claude.ai/move-claude-science and copy any other files you want to keep.